Overnight firewall logs at a publishing house show a call to Anthropic roughly twice a minute from one server, although nobody asked Claude anything in Slack. The network technician suspects a stuck job.

The server runs Claude Tag's self-hosted Agent Proxy (public beta), which carries outbound traffic for sessions in a self-hosted environment, and the pattern matches its heartbeat. About every 30 seconds the proxy calls the Anthropic API with details such as a random ID and its version. It makes three other kinds of call to that API on its own behalf: getting short-lived tokens with its Agent Proxy key, getting Anthropic API tokens for runners and sessions, and fetching the certificate authority (CA) certificate for the GitHub relay, through which it passes GitHub requests to Anthropic. The running proxy sends no telemetry and calls no other Anthropic address for itself.